# Glossary: runtime terms for self-hosted Claude Managed Agents on Kubernetes

**Self-hosted access.** Your Anthropic account team handles requests for access to self-hosted Claude Managed Agents. Someone whose Claude Console organization already has access signs in to the Claude Console at https://platform.claude.com and switches to that organization.

**Sandbox.** The Kubernetes pod in which an agent's commands run during a session.

**Sandboxed runtime.** Either gVisor or Kata. Its purpose in a self-hosted deployment is to stand between the commands that agents run and the kernel of the node. Anthropic recommends using one.

**`runc`.** The standard container runtime. It is the option left for nodes that can run neither gVisor nor Kata. A sandbox under `runc` is an ordinary container, so agents' commands use the same kernel as the node.

**Shared-kernel risk.** The exposure that comes with `runc`. A flaw in the node's kernel can hand an agent control of that node, and with it every pod that the node runs.

**RuntimeClass.** A Kubernetes object with two effects on sandbox pods: it picks their runtime, and it picks the nodes where they run. A `runc` deployment uses a class named `runc`.

**`scheduling` block.** The part of the `runc` RuntimeClass that directs sandbox pods to the nodes reserved for them. It has to be kept. With the block removed, sandboxes can run next to your other workloads, which puts those workloads within reach of the shared-kernel risk.